Completing the purchase is not the last click in Google Cloud Marketplace. To move on to the Claude page in the Google Cloud console, the buyer returns to the same listing and chooses **Manage on Console**. The purchase itself begins with **Subscribe**, and it can be made by someone who is permitted to buy in Marketplace on the billing account. The listing to look for is **Claude Models on Google Cloud (Anthropic managed)**, Anthropic's Claude API reached through a Google Cloud project.